**Q: How do I launch the demo chat window from Anthropic's customer support agent guide? And can I redo it in another language?**

The test deployment is a Streamlit chat interface, defined in a Python `main()` function in `app.py`. The file ends with:

```python
if __name__ == "__main__":
    main()
```

Start it with:

```bash
streamlit run app.py
```

On languages, the answer differs by piece. Streamlit is a Python framework, so the interface is shown in Python only. The `ChatBot` class, which wraps the interactions with the Anthropic SDK by calling the Claude API and processing each user input, is the piece that you can port to any language.